Configuration values can be published by a Python MCP server as JSON strings, one per key, at the URI template `config://settings/{key}`. The function behind that template takes two parameters: `key`, filled from the URI, and `ctx`, typed as FastMCP's `Context` (imported from `mcp.server.fastmcp`). So context is available to resources as well as to tools. Anthropic's mcp-builder skill illustrates the pattern in its Python guide with the resource named `get_setting`.

```python
from mcp.server.fastmcp import FastMCP, Context

@mcp.resource("config://settings/{key}")
async def get_setting(key: str, ctx: Context) -> str:
    settings = await load_settings()
    return json.dumps(settings.get(key, {}))
```